# Review: `sshd_config` change for a host that serves Claude Desktop

The host runs SSH remote sessions, in which Claude Desktop starts a remote server and Claude Code under the user's account. The proposed lines follow, with a placeholder for the SFTP program:

```
MaxSessions 1
Subsystem sftp <sftp-program> -R
```

**On `MaxSessions 1`.** This shuts out the app's built-in SSH client, so devices can connect only with their OpenSSH client. macOS and Linux devices already default to it and need Claude Desktop 3.1623.0 or later. Windows devices must be switched to the OpenSSH client for every host. Please confirm that, or raise the limit.

**On `-R`.** The change description says that this read-only option stops sessions from writing files. It doesn't limit all of a session's file access. Claude Code reads and edits files on the host directly, and Claude Desktop can list and read files without the SFTP service. The SFTP log is incomplete for the same reasons. To record reads and writes, audit on the host, for example with `auditd` on Linux.

**On having `Subsystem sftp` at all.** Enabling it and reloading the SSH server is the fix when Claude Desktop tells a user that SFTP features are off and says "turn on SFTP". If the notice says "see why SFTP doesn't start", run `sftp` with the same host from a terminal on the device, and repair on the host whatever blocks it.

**One more check.** SFTP has to see the home directory at the same path that the login shell does. When the notice says "let SFTP reach your home folder", set up the SSH server so that the two paths match.